**Dependencies, scripts and port for the Zoom plugin's Hello World Zoom App?**

The Hello World Zoom App, an example in the partner-built Zoom plugin for Claude (anthropics/knowledge-work-plugins), lists four dependencies and two npm scripts in its `package.json`:

```json
"scripts": {
  "start": "node server.js",
  "dev": "nodemon server.js"
},
"dependencies": {
  "express": "^4.18.0",
  "cookie-session": "^2.0.0",
  "axios": "^1.6.0",
  "dotenv": "^16.0.0"
}
```

Express runs the server, cookie-session holds the session, axios makes the calls to Zoom, and dotenv loads the `.env` file. The `start` script runs `node server.js`, while `dev` runs it through nodemon. For the port, `server.js` uses `process.env.PORT` when that is set and falls back to 3000:

```javascript
const PORT = process.env.PORT || 3000;
```